Cache hit rate analysis is an ongoing best practice for Claude's prompt caching: review how often requests read from the cache, and adjust your caching strategy as needed. When the numbers look wrong, cache diagnostics shortens the investigation. With that feature, the API compares consecutive requests and reports where the prompt prefix diverged, which takes care of many manual troubleshooting steps automatically.